An operations manager wants a file of sign-ins to the company's accounting workspace. She wonders whether to reuse the currency and date arguments from her ledger export.

She should leave them out. The TRES Finance Login History report (`LOGIN_HISTORY`) has a different shape from the other exports, as the tres-report-create skill in the TRES Finance plugin for Claude Code notes. Its query, `loginHistoryExport`, takes only `exportFormat: String!`, `exportName: String!` and `outputFormat: ReportOutputFormat`. It has no currency, limit or timestamp arguments, and it returns `success` and `reportId`:

```graphql
query($exportFormat: String!, $exportName: String!, $outputFormat: ReportOutputFormat) {
  loginHistoryExport(exportFormat: $exportFormat, exportName: $exportName, outputFormat: $outputFormat) {
    success
    reportId
  }
}
```

Here `exportFormat` is `LOGIN_HISTORY`, and `outputFormat` is `"CSV"` or `"XLSX"`.